Nadia has shipped four rounds of changes to her scheduling app for dog groomers, and her retention numbers look about the same as they did after the first round. She is torn between building one more feature and scrapping the idea.

Anthropic's guide "The Founder's Playbook: Building an AI-Native Startup" addresses this point in its chapter on the MVP (minimum viable product) stage. A founder who has completed three or more iteration cycles without meaningful movement toward their product-market fit benchmarks should, it recommends, use Claude to run a diagnostic before deciding what to do next. Product-market fit means that an identifiable group of users returns to the product, pays for it, or tells others about it.

Nadia is past the three-cycle threshold, so the diagnostic comes before either choice. The guide's view is that the MVP stage exists to surface such results before a founder over-invests in the wrong answer.